**Which Claude API tools use the run-it-yourself flow**

Receiving a `tool_use` block, executing the tool in your own code, and optionally sending back a `tool_result` block describes only one of the two tool types in the Claude API. Tools that work this way are called client tools. The other type has no single shared pattern, since every tool in it is documented individually with behavior of its own, as with the web search tool. Those are called server tools.